A platform engineer, Kwame, keeps his company's setup in code. He wants a TypeScript script that registers a place for the organization's telemetry to go, but only after checking which ones are already registered.

In the Anthropic TypeScript SDK these places are organization telemetry destinations, handled by the beta resource `client.beta.organization.telemetryDestinations`. Two methods cover his script, and neither takes an ID, only an object of request parameters:

```ts
const existing = await client.beta.organization.telemetryDestinations.list({ ...params });
const created = await client.beta.organization.telemetryDestinations.create({ ...params });
```

Both use the path /v1/organizations/telemetry_destinations. `list` sends GET and returns a `BetaTelemetryDestinationsPageCursor`, which Kwame's script checks first. `create` sends POST and returns the new destination as a `BetaTelemetryDestination`.